"Respond with text only and do not call a tool" is a line that a custom summarization prompt on the Claude API needs to include for itself. The server's own prompt is not combined with the custom one but replaced in full. This is how `instructions` behaves in on-demand compaction (beta `compact-2026-09-04`). An empty value does not replace anything, because the API counts blank `instructions` as absent.